**Every call in our gateway logs shows the same caller, no matter who started the session. We use `supplier: azure` on self-hosted Claude Managed Agents. Bug?**

That's how the supplier works. The `azure` credential supplier gets a Microsoft Entra ID token issued to the server's own Azure identity, the one you set up as for Entra ID under Microsoft Foundry. The token names that identity and no person, so the model gateway can't learn from it who is calling.

A gateway that must know the person needs the `oauth_exchange` supplier. There the server calls an HTTP callback that you build, and the request includes a `principal`, which is the caller that created the session. Your callback can use it to return an assertion for a token that names one user.